**`mcp-tunnel` and other defaults in compromise commands**

`mcp-tunnel` is the install name that the Helm commands in the Claude Enterprise MCP tunnel compromise response assume, together with `values.yaml`. An install with another name uses that name in place of `mcp-tunnel` in each of its steps and commands. Docker Compose commands run in the install's deployment directory. Installs managed by Argo CD or `kubectl apply`, including Kustomize, follow the Helm instructions wherever their tool has none of its own. All of these rules hold unless a step says otherwise.